**Q: I've always figured "token" is just jargon for "word" when people talk about Claude. Are they the same thing?**

Not exactly. Tokenization is the first stage of Claude's processing after the Anthropic API receives a request, and in it Claude breaks the input text into smaller chunks called tokens. A token can be a whole word, but it can also be part of a word, a space, or a symbol. Thinking of each word as one token is a handy simplification, not the precise rule. As an illustration, the input "What is quantum computing?" can be pictured as the tokens "What", "is", "quantum", "computing" and "?", where the question mark is a symbol that counts as a token of its own.